A developer adding a research feature to a museum's exhibit-planning app has chosen Claude Fable 5.2 and plans to pick the middle setting as a safe compromise. That setting is effort, which on Claude Platform trades cost for intelligence per request. Measured results suggest testing the ends too.

Anthropic ran Claude Fable 5.2 before its release on DeepResearch Bench II, a rubric-graded research benchmark. These results cover the 44 tasks that every setting answered and the judge fully graded:

| Effort | Score | Cost per task |
| --- | --- | --- |
| `low` | 54.5% | $1.50 |
| `medium` | 55.0% | $2.20 |
| `high` | 57.7% | $4.86 |

`medium` was not measurably better than `low`: 0.6 points, with a 95% interval of -0.6 to 1.8. `high` gained 3.3 points over `low` (1.7 to 4.9) for 3.2 times the cost. On this evidence, the developer should evaluate `low` for economy and `high` for quality.